Tracking a hold over its life requires recording that it was issued, when, over what scope, to whom, and when it next needs reaffirming. At first issuance these go into seven fields: `issued: true`, `issued_date`, `scope`, `custodians`, `last_refresh`, `next_refresh` and `released: null`. The last-refresh date starts out the same as the issue date, while the next refresh is set 6 months later by default.

```yaml
last_refresh: [YYYY-MM-DD]   # same as issued_date on first issuance
next_refresh: [YYYY-MM-DD]   # default: issued_date + 6 months
```

The fields form the `legal_hold` block in `_log.yaml`, written by the legal-hold skill of Anthropic's litigation-legal plugin in the claude-for-legal repository.